An administrator at a game studio enabled only an Opus model in the studio's Google Cloud project. She worries that Claude Code's side jobs, such as session title generation, will call a Sonnet model that the project lacks.

On Google Cloud's Agent Platform (formerly Vertex AI), background tasks go to the default Sonnet model until a primary model is selected, and then they use the selected model. Selecting means using `--model`, `ANTHROPIC_MODEL` or the `model` setting. Background tasks also follow the model set with `ANTHROPIC_DEFAULT_MODEL` when the session starts on it.

Her case is covered as well. Setting `ANTHROPIC_DEFAULT_OPUS_MODEL` while leaving `ANTHROPIC_DEFAULT_SONNET_MODEL` unset counts as a selection, because a project that steers its own Opus may not have the built-in Sonnet model enabled:

```bash
export ANTHROPIC_DEFAULT_OPUS_MODEL='claude-opus-4-8'
```